**How tool code and hook code differ in shape (Claude Agent SDK, Python)**

An async function that follows a specific signature and is wrapped in `HookMatcher` is a hook, a callback that the SDK fires on a lifecycle event. A function that carries the `@tool` decorator and is exposed through an MCP server is a tool, which the model calls by choice. Both shapes appear together in one file of the Agent SDK workshop's guided demo, `memory.py`, where they form the two halves of the agent's memory. The demo registers the halves like this:

```python
mcp_servers["memory"] = make_memory_server()
hooks = {"UserPromptSubmit": [memory_hook]}
```